**We escalate harder chats from Claude Haiku 4.5 to Claude Haiku 5.5 partway through. Does the new model have to start reasoning from scratch, and what should I forward to it?**

Forward everything. Whenever a router or fallback moves a conversation between Claude models, keep sending the whole history.

For your particular direction there's no loss: a switch from Claude Haiku 4.5 to Claude Haiku 5.5 keeps the conversation's reasoning. The reverse behaves differently. Claude Haiku 4.5 can't read thinking blocks (the content blocks that carry reasoning) from Claude Haiku 5.5, so the API drops them from requests to Claude Haiku 4.5 without an error. For any other pair of models, check whether that switch keeps the reasoning before relying on it.